The Lawstronaut MCP server, which the Lawstronaut plugin in the Claude marketplace connects to Claude over the Model Context Protocol, provides five tools in addition to its ten `list_` tools:

```
get_document_text
get_markdown
get_document_with_version
get_source_url
horizon_scan
```

Four of these names start with `get_`. The fifth, `horizon_scan`, is the only tool on the server whose name begins with neither `get_` nor `list_`.